Tomás writes scripts for a publishing house and is used to APIs that take a page number. He wants to see the batch jobs that sit just past a particular one he already knows, and he looks for something like "page 3" in the Claude API.

The List Message Batches endpoint (`GET /v1/messages/batches`) pages with cursors. A cursor is the ID of an object that marks a position in the list. Two optional string query parameters accept one. Setting `after_id` returns the page of results immediately after the object with that ID, and setting `before_id` returns the page immediately before it.

```bash
curl "https://api.anthropic.com/v1/messages/batches?after_id=msgbatch_013Zva2CMHLNnXjNJJKqJ2EF" \
    -H 'anthropic-version: 2026-10-21' \
    -H "Authorization: Bearer $ANTHROPIC_API_KEY"
```

Replacing `after_id` with `before_id` moves in the other direction from the same batch.